A game studio's infrastructure engineer, Kenji, copied one set of Claude programs to a dozen mixed servers. On two of them, Claude Desktop users starting an SSH remote session see `Ask your admin to check Claude’s installation on <host>`. Their devices have `sshHostProgramsPreinstalled` on, and the card says the installation didn't pass its startup check.

Kenji reads the path and the reason in the device's `ssh.log`, then compares them with the causes, which include these:

* A file or a parent folder doesn't meet the conditions for the installed files.
* The SSH user can't run the file.
* The build is for another processor or C library.
* An application allowlist on the host doesn't trust the file yet.
* Claude Code reports a version that differs from its file's name.

His servers are mixed, so he checks the processor and C library first.